**Why Claude Code asks before touching a `.lnk` file**

Deleting a Windows shortcut (`.lnk`), moving one or writing one brings up a question before the command goes ahead, and the same holds for system files. This applies to Bash commands that Claude Code runs on Windows. The behavior dates from December 9, 2026, when Claude Code 2.1.341 introduced it.